# A conversation about catching up on releases of self-hosted Claude Managed Agents

**Engineer:** I joined last week, and I can't see the self-hosted Claude Managed Agents material. Do I need to request access?

**Lead:** Our Claude Console organization already has it. Sign in to the Claude Console and switch to that organization. An organization without access asks its Anthropic account team.

**Engineer:** Done. How do I tell which release we run?

**Lead:** Look at the name of the archive that we installed from. The release number is in it. Ours is 0.17.0, and the current release is 0.20.0.

**Engineer:** Then we install 0.18.0 first and work up?

**Lead:** No. Any earlier release can go straight to 0.20.0, on Kubernetes or on Docker Compose. You skip installing the releases in between, but you still make their changes. The upgrade procedure groups those under "From" headings. We apply the group for our release and every later group, so the "From 0.18.0" changes count for us too.

**Engineer:** Is that the full list?

**Lead:** Less common changes are in `CHANGELOG.md` in the new archive. Read the entry for each release after ours, and watch for security fixes that call for replacing keys. Don't follow the changelog's upgrade procedure, though. The one in Anthropic's upgrade documentation takes its place.

**Engineer:** Will users notice?

**Lead:** Yes. The server is unavailable while we switch releases, so we plan a maintenance window. We extract the new release and copy our settings to it beforehand.

**Engineer:** Does every upgrade take that much work?

**Lead:** A patch release changes only the third number and has no schema migration. For those we skip the backup and the "From" changes, and on Kubernetes the servers can keep running.